**The first block is not always reasoning**

Treating the first content block of every response as a thinking block is an unsafe shortcut in a Claude API agent that uses adaptive thinking. In Anthropic's example on `claude-opus-5-6`, one response opens directly with a tool call, because Claude can skip thinking when the next step is obvious. Python code stays correct in both situations if it returns the full content to the history and picks blocks out by `block.type`, whose values here are `"thinking"`, `"tool_use"` and `"text"`.

```python
messages.append({"role": "assistant", "content": response.content})
calls = [block for block in response.content if block.type == "tool_use"]
```